The scope of on-demand compaction is the full request. When a Claude API call includes `"compaction": {"type": "summarize"}` and the `compact-2026-09-04` beta header, each message that was sent is summarized, and this happens once. The result is a signed `compaction` block. On the requests that follow, the block stands in for those messages, and Claude receives the summary at the place in the conversation that they used to occupy. The feature is in beta.